# Code Review: Resuming Support Conversations with the TypeScript Agent SDK

The change under review hosts a support agent with the Claude Agent SDK's hybrid pattern, where containers stop while idle and start again when a customer writes back. It also bumps the SDK by one patch version.

```typescript
import { query } from "@anthropic-ai/claude-agent-sdk";

declare const userInput: string;
declare const sessionId: string;

for await (const message of query({
  prompt: userInput,
  options: { resume: sessionId },
})) {
  // ...
}
```

**Blocking: no session store.** Passing `resume` is half of the pattern. Transcripts live on the container's disk by default, so shutting the container down with no `SessionStore` configured destroys the transcript. Hybrid hosting requires the store. Suggested version:

```typescript
import { query, type SessionStore } from "@anthropic-ai/claude-agent-sdk";

declare const userInput: string;
declare const sessionId: string;
declare const sessionStore: SessionStore;

for await (const message of query({
  prompt: userInput,
  options: { resume: sessionId, sessionStore },
})) {
  // ...
}
```

Back `sessionStore` with an object store, a key-value store, a database, or an adapter of your own, and read `sessionId` from our database by user. The Python SDK equivalent is `ClaudeAgentOptions(resume=session_id, session_store=session_store)`. Because the snippet uses top-level `await`, save it as `.mts` or set `"type": "module"` in `package.json`.

**Question: idle timeout.** What is the provider's idle timeout set to? It should reflect how frequently we expect customers to return.

**Blocking: version bump.** The Claude Code binary that ships inside the SDK is pinned to the package version, so this bump updates the CLI too. Breaking changes can land in patch releases. Please read the TypeScript SDK changelog and confirm that you have done so before merging, as with every update.